# Design Note: Identity Governance for Claude Enterprise

**Question.** Who, or what, has access to Claude, and should that access continue? Four vendors answer through the Claude Compliance API, the interface that gives security platforms data about Claude activity. They divide between a focus on people's accounts and a focus on non-human identities (NHI), such as keys and agents.

**Accounts held by people**

Torch Security reads the Claude org directory and the activity feed, then correlates every account with a real identity. Its access reviews flag three conditions: group grants made out of band (outside SCIM, the standard for automated user provisioning), orphaned accounts, and dormant access. Torch is read-only, and it never touches conversation content.

Twine Security works through Alex, its AI digital employee. Alex maps who has access to Claude Enterprise along with the roles, groups, and connectors each person holds. It flags risks such as accounts provisioned outside the identity provider, and it routes remediation to a human for approval.

**Keys and agents**

Token Security discovers, governs, and secures the non-human identities that power Claude usage. Within its unified NHI security platform, it surfaces stale keys, ownership gaps, and agent activity.

Venice connects the two groups. It discovers Claude Enterprise users and correlates AI agents with the identities of their owners. Each one receives a blast-radius score, and standing privilege is flagged so that the security team can move it to just-in-time access.

**Selection**

| Priority | Integration |
|---|---|
| Read-only access reviews | Torch Security |
| Fixes approved by a person | Twine Security |
| Stale keys and unclear ownership | Token Security |
| Replacing standing privilege with just-in-time access | Venice |